# Code Review: A Personal Claude Code Settings File

A developer asked for feedback on this draft of `~/.claude/settings.json`, the user-level Claude Code settings file. The goal was to run lint and tests without prompts and to block reads of `.env` files.

```text
{
  // always run the tests before finishing
  "permissions": {
    "allow": ["Bash(npm run lint)", "Bash(npm run test *)",],
    "deny": ["Read(./.env)", "Read(./.env.*)"]
  }
}
```

**Blocking: two syntax errors.** Claude Code settings files are strict JSON. The `//` line and the comma after the last `allow` entry are each invalid, and Claude Code would flag the file as a Settings Error the next time it starts.

**The comment belongs elsewhere.** It reads like a standing instruction for Claude. Claude Code's system prompt isn't published; the ways to supply standing instructions are `CLAUDE.md` files and the `--append-system-prompt` flag.

**The rules are correct.** Each entry under `permissions` names a tool and what it may do, and these four entries match the goal.

**Suggestion: add a `$schema` key.** VS Code, Cursor, and other editors that support JSON schema then provide autocomplete and inline validation. Expect occasional lag behind the newest CLI releases: a recently documented key may draw a warning without the configuration being invalid.

```json
{
  "$schema": "https://json.schemastore.org/claude-code-settings.json",
  "permissions": {
    "allow": ["Bash(npm run lint)", "Bash(npm run test *)"],
    "deny": ["Read(./.env)", "Read(./.env.*)"]
  }
}
```

After saving the corrected version, run `/status` in Claude Code to verify that it loaded.